**Cutting routine permission prompts in Claude Code**

On a long task whose general direction you trust, Claude Code can hand the review of actions to a classifier model so that you aren't approving each one. Before an action runs, the classifier checks whether it exceeds what you asked for, aims at infrastructure that isn't recognized, or obeys hostile content that Claude read, and it blocks what it considers risky. This permission mode is called auto mode. It reduces prompts without guaranteeing safety, so sensitive operations still need your own review.